# Reviewer Briefing: Quality Control for comps-analysis Output

**Subject.** Spreadsheets of peer-company metrics built with the comps-analysis skill from Anthropic's anthropics/financial-services repository. The repository states that its agents draft work product for review by a qualified professional, and the skill itself recommends that a second person check the formulas.

**Margins.** Gross margin should be higher than EBITDA margin (earnings before interest, taxes, depreciation and amortization as a share of revenue), and EBITDA margin should be higher than net margin. The skill calls this ordering "always true by definition".

**Multiples.** EV stands for enterprise value, and P/E is the price-to-earnings ratio. The skill's typical ranges are:

| Multiple | Typical range | Skill's note |
|---|---|---|
| EV/Revenue | 0.5-20x | varies widely by industry |
| EV/EBITDA | 8-25x | fairly consistent across industries |
| P/E | 10-50x | depends on growth rate |

**Patterns across peers.** Faster growth usually goes with higher multiples, and larger companies often show better margins because of scale benefits. Both are stated as tendencies.

**Formula errors.** Four mistakes on the skill's list concern calculations. One is mixing market cap and enterprise value. Another is dividing figures from different periods, such as LTM (last twelve months) against quarterly. The third is typing numbers into formulas where cell references belong, and the fourth is averaging percentages incorrectly when the median should be used.

**Mechanical checks.** Statistics ranges and quartile logic need verifying, as do formula references. The sheet should be searched for #DIV/0! and #REF! errors and compared against known benchmarks. A finished analysis carries a date stamp, and the skill's tips add dated version names for files and templates saved for reuse.